Before adding anything to Claude, a virtual assistant who manages online shops for several craft sellers likes to know exactly what a package contains and which outside service it reaches. A client has asked him to look at a translation tool for her Etsy store.

The Translate Listings for Etsy plugin in the Claude marketplace has six parts: one connector and five skills. The connector, the part that links to an external service, is Makebox, and it connects to `mcp.makebox.ai`. Each skill covers one kind of task:

- `choose-languages` helps decide which languages to translate into first.
- `review-translation` checks a translation that already exists.
- `translate-buyer-messages` handles messages and order notes from buyers.
- `translate-listing` translates a listing into one or more languages.
- `translate-many-listings` translates several listings into one language.

He can report to the client that Makebox is the only connector listed.